**Office JS or openpyxl: the two environments in the lbo-model skill**

The lbo-model skill, part of the model-builder plugin in Anthropic's anthropics/financial-services repository, guides Claude in completing leveraged buyout (LBO) templates in Excel. Its instructions differ by where Claude is working.

| | Inside Excel (Office Add-in / Office JS) | Standalone .xlsx, no live Excel session |
|---|---|---|
| Tool | Office JS, through `Excel.run(async (context) => {...})`, not Python/openpyxl | Python with openpyxl |
| Writing a formula | `range.formulas = [["=B5*B6"]]` | `ws["D20"] = "=B5*B6"` |
| Recalculation | No separate step, since Excel recalculates natively in the live workbook | Run `recalc.py` before delivery |

One principle holds in both columns: every calculation must be an Excel formula, so that the model stays dynamic and updates when inputs change. Computing a value in Python and hardcoding the result is prohibited. With openpyxl, that means `cell.value = "=B5*B6"` and not `cell.value = 1250`. With Office JS, it means setting `range.formulas` and never `range.values` for anything that should be a calculation. A number that should come from another cell is written as a cell reference and is never typed.

Office JS has a pitfall that the skill flags separately. Calling `.merge()` and then setting `.values` on the merged range throws `InvalidArgument`, because the range still reports its original dimensions. The safe order writes the value to the top-left cell alone and merges afterward:

```js
ws.getRange("A7").values = [["SOURCES & USES"]]
ws.getRange("A7:F7").merge();
```

Most examples in the skill are written for openpyxl. The same principles apply to Office JS, with the API calls translated.